**`session_store_flush` (Claude Agent SDK for Python)**

`session_store_flush` is a `ClaudeAgentOptions` field typed `Literal["batched", "eager"]`. It decides when mirrored transcript entries are flushed to `session_store`, the external backend that holds copies of session transcripts. The default, `"batched"`, flushes once per turn or when the buffer fills. The alternative, `"eager"`, triggers a background flush after every frame. The field is ignored when `session_store` is `None`.

```python
from claude_agent_sdk import ClaudeAgentOptions

options = ClaudeAgentOptions(
    session_store=my_store,
    session_store_flush="eager",
)
```